**Python, `openai` library, Claude as the model. Where in the response object does the reply text end up, and how should the client be built?**

Read it from `response.choices[0].message.content`. To use Anthropic's OpenAI SDK compatibility layer from Python, construct the client with your Developer API key and the Claude API base URL, then call Chat Completions with a Claude model name:

```python
import os

from openai import OpenAI

client = OpenAI(
    api_key=os.environ.get("ANTHROPIC_API_KEY"),
    base_url="https://api.anthropic.com/v1/",
)

response = client.chat.completions.create(
    model="claude-opus-5-6",
    messages=[
        {"role": "system", "content": "You are a concise gardening advisor."},
        {"role": "user", "content": "When should I prune roses?"},
    ],
)

print(response.choices[0].message.content)
```

The `system` message carries your instructions and the `user` message carries the question. If your key is a personal or service account key scoped to the organization, also send the `anthropic-workspace-id` header on every request.